A brewery tracks fermentation with two programs: a Java application for batch records and a Rust daemon that reads tank sensors. Both get their settings from environment variables, and the developer wants each to call Claude through AWS without a region or workspace hard-coded in either one.

Claude Platform on AWS, Anthropic's service on AWS infrastructure, has a from-environment helper in both SDKs. With `AWS_REGION` and `ANTHROPIC_AWS_WORKSPACE_ID` set (both required, no defaults), Java plugs an AWS backend into the client builder:

```java
import com.anthropic.aws.backends.AwsBackend;

AnthropicOkHttpClient.builder().backend(AwsBackend.fromEnv()).build();
```

`AwsBackend` comes from the artifact `com.anthropic:anthropic-java-aws`, which goes beside `anthropic-java` at the same version.

Rust enables a feature with `cargo add anthropic --features aws` and then builds the client:

```rust
let client = anthropic::platforms::aws::Client::from_env()?;
```

Both clients take bare model IDs such as `claude-opus-5-6`.